# Worked example: checking a short proof with the math-olympiad skill

Suppose a user pastes a brief competition proof and asks, "Is this proof correct?" The math-olympiad skill, from Anthropic's anthropics/claude-plugins-official repository, decides its route by request type.

**Routing.** This question skips directly to verification, which is step 4 of the workflow, with adversarial plus spec-gaming checks. Other requests would have gone elsewhere. A request to prove an IMO, Putnam or USAMO statement gets the full workflow and 5-pass adversarial verification. An AIME problem with a numeric answer gets best-of-N attempts, a majority vote and only an answer check. "Simplify this proof" jumps to presentation, step 8.

**Setup.** The verifier is an agent in a fresh context whose job is to attack the argument.

**Check one: the open-problem test.** The verifier asks, "Does this prove RH?", where RH stands for the Riemann hypothesis. It takes the theorem's specialization to the zeta function ζ. Should that specialization be a famous open problem, the conclusion is that the proof contains a gap. Among its red flags, the skill calls this one the most reliable.

**Check two: the general lemma.** Because the proof is short, the skill has Claude extract the general lemma behind it and try 2×2 counterexamples. Two outcomes are possible:

- No counterexample turns up, and this check has found nothing against the proof.
- A counterexample turns up, so the general form is false. Claude must then find what is special about this particular instance, the feature that would make the step valid here although it fails in general.

Both checks appear among the skill's "five things that change outcomes".